**Q: I'm new to Claude Tag. How do I get Claude into a Slack group message and ask it for something?**

Add Claude as one of the people when you start the group DM, which is Slack's direct message among several people. Then send your request with an `@Claude` mention:

```text
@Claude draft a rollout checklist for the pricing page change.
```

Look for the answer in a thread under your message, because that is where Claude replies.

An admin decides who can use Claude, and that decision covers group DMs as well as channels. Moving a conversation from a channel to a group DM doesn't get around a restriction on who can use Claude Tag.